Every message sent to a parking-garage kiosk should trigger a space-count lookup, so the developer wants to make the call mandatory. The kiosk runs Claude Haiku 4.5 (`claude-haiku-4-5-20251001`) with a token target for reasoning.

That setup is manual extended thinking, `thinking: {"type": "enabled", "budget_tokens": N}`, the only thinking mode that Claude Haiku 4.5 offers. In this mode the Claude API supports two `tool_choice` values: `{"type": "auto"}`, the default, and `{"type": "none"}`. Tool use cannot be forced while it is on.

The developer can keep `auto` and write a detailed tool description that says when the lookup should be used. Thinking is also off by default on Claude Haiku 4.5, so omitting `thinking` leaves manual extended thinking out of the request. Adaptive thinking accepts forced tool use, except on certain listed models.